Throwing away the partial output and repeating the request is sometimes the correct response to a broken Claude stream. Most interrupted Messages API streams can be picked up from the most recent text block with a continuation request, which carries the saved partial response. Before building one, check which features the original request used. When the stream used structured outputs or strict tools, continuing is the wrong move, and the request should be resent.